**Q: How can an MCP server tell clients how long a tool list or resource stays fresh?**

Through two fields that the 2026-07-28 Model Context Protocol (MCP) revision made required via a new `CacheableResult` interface (SEP-2549). They appear on results of `server/discover`, `tools/list`, `prompts/list`, `resources/list`, `resources/read` and `resources/templates/list`.

`ttlMs` is a freshness hint in milliseconds that lets clients cache responses and poll less. `cacheScope` is `"public"` or `"private"` and controls whether shared intermediaries may cache the response. A result fragment with a one-minute hint looks like this:

```json
{ "ttlMs": 60000, "cacheScope": "private" }
```

Neither field replaces the existing `listChanged` notifications; both complement them.